In Enterprise Frontier Safeguards (beta), customer-owned storage moves the home of a workspace's Sealed Safety Data to a bucket that belongs to your cloud account. Setting it up has three broad parts: create the bucket, for instance in Amazon S3, connect it in the Claude Console, and confirm that Sealed Safety Data shows up in it. One warning applies before you start. Using a bucket for the first time ties it to that Anthropic organization, and you should regard the tie as permanent.